**When a policy is checked in production: a timeline for openshell-policy**

This sequence follows one kind of agent through the Run (production) phase of the `openshell-policy` quickstart in anthropics/claude-quickstarts. The starting policy is `policy.yaml`, and the ceiling is the signed maximum of network access for that agent's NVIDIA OpenShell sandboxes.

**A file changes.** CI runs `agentpolicy check` on each change to `policy/`, using the real prover on `PATH`, which `.github/workflows` installs pinned by checksum. A pull request against `policy.yaml` is one of two routes to more access, and the other is a return to Discover in staging.

**A sandbox is about to get a worker.** The dispatcher proves the sandbox first.

**The session runs.** The audit collector keeps recording, and those records are the evidence of what the agent reached. If a person approves a rule at the gateway (`openshell rule approve`) or writes one there (`openshell policy update`), it goes live immediately without a proof, because the ceiling binds `agentpolicy` and not the gateway. An approved proposal is recorded as a grant, whereas a policy update leaves no record.

**The ceiling or starting policy is narrowed.** Only new sandboxes receive the change, and existing ones keep their rules. The quickstart says to stop the sessions that were already running.

**The session's next work item arrives.** An existing sandbox is now checked against the ceiling, not against the new starting policy. Gateway edits are first examined at this point too. A sandbox outside the ceiling is replaced, and one the prover cannot decide gets no worker until a person removes the rule or deletes the sandbox.

**Later review.** `agentpolicy shrink`, which lists unused starting grants, is run without `--apply` as a report, and a person decides what to remove.